**Person or workload: choosing how to authenticate message reads**

Decide first who will read the messages that Anthropic flagged in a Safety Case on Claude Platform. An investigator at their own computer signs in with the CLI, while a workload uses Workload Identity Federation. The admin role in the Claude Console organization is a prerequisite. Don't count on a workspace to narrow the access, because the token reaches every workspace in the organization regardless of which one it was obtained for. Both routes produce an access token for the Safety Cases API (beta) with the scope `flagged_messages:read`.